Waiting on your client doesn't keep a thread alive once its workflow run is finished with it. In Claude Managed Agents (beta), a workflow run executes an agent-written program, with each agent in its own session thread. After a thread has returned its result, or the run has finished with it, the server may put it away before the run itself ends, stopping it beforehand if it is still running or waiting on you. That step is archiving, and it leaves the thread in the thread list with status `terminated`.